**Q: Our prototype on the Claude API uses message threads, the MCP connector and server-side `fallbacks`. Management wants it on Vertex AI. Feasible?**

Not in its current form. Google Cloud Vertex AI supports neither message threads nor the MCP connector, and Amazon Bedrock doesn't either. Both features are in beta on three platforms: the Claude API, Claude Platform on AWS and Microsoft Foundry. For threads, the beta value is `message-threads-2026-08-12`.

Those three platforms aren't fully interchangeable for your prototype, though. If it uses server-side `fallbacks` together with a thread, that pairing is documented for the Claude API only. Claude Platform on AWS or Foundry would give you threads and the MCP connector in beta, but don't count on the thread-plus-`fallbacks` combination there.